**Your Helm release isn't called `cma`: what to change**

An environment with a different Helm release name needs edits in two spots when you recover self-hosted Claude Managed Agents on GKE: after `helm install`, and in the label selector, where `name=cma` carries the release name. Its namespace, values files, and `--set` options go in as well. Working from the top directory of the server's release archive, adapt these four commands, which reinstall the sandbox chart:

```bash
kubectl -n cma delete sandboxtemplates,sandboxwarmpools --all
kubectl -n cma delete secret -l owner=helm,name=cma
helm install cma kubernetes/chart --namespace cma -f cma-values.yaml --wait
kubectl -n cma rollout restart deployment
```